The DoubleVerify plugin for Claude, a Beta listing in the Claude marketplace, contains one connector and three skills. Its connector is named Dv and connects to mcp.doubleverify.com. The skills are dv-feedback, which records feedback that users volunteer about the plugin; dv-program-context, which settles which program to use in a chat; and dv-reporting, the required entry point for DoubleVerify (DV) Pinnacle data access.